Nadia's company creates a new public Slack channel for every client project, and she adds Claude to each by hand. There is also a family of social channels where she never wants it to appear.

Claude Tag, which is Claude working in a team's Slack channels, covers both needs with channel name rules. These are two lists of name patterns on the Advanced tab of the Slack page (the organization-wide root) and of each workspace's page in the admin console:

- **Auto-join channel patterns** add Claude Tag to new public channels.
- **Blocked channel patterns** keep Claude Tag out of any channel whose name matches.

Nadia opens her workspace's page, enters a pattern for the project channels in the auto-join list and puts a pattern for the social channels in the blocked list.